To go from a running SPIRE Agent to readable token claims takes a single pipeline. It requests a JWT-SVID, the signed identity token a workload exchanges for Claude API access, then isolates the token and decodes its payload:

```bash
spire-agent api fetch jwt -audience https://api.anthropic.com -socketPath /run/spire/sockets/agent.sock -output json \
 | jq -r '.[0].svids[0].svid' \
 | jq -rR 'split(".")[1] | gsub("-";"+") | gsub("_";"/") | @base64d | fromjson'
```

The index `.[0]` selects the SVID response and skips the bundle response. Both come back together in a two-element array on SPIRE versions that support the flag responsible for that format, `-output json`.